**Q: Computer Use Best Practices is containerized like the Computer Use Demo, so I can just run it on my Mac, correct?**

No. In Claude Quickstarts (GitHub repository anthropics/claude-quickstarts), the Computer Use Demo is the containerized project. Computer Use Best Practices is a pedagogical, native-macOS reference implementation of a computer-use agent, and it runs directly against the macOS desktop instead of inside a container. The repository's README attaches a warning to that fact: "run it in a VM!" Set up a virtual machine (VM) and run the agent there. The project demonstrates common patterns for building more reliable and cost-effective computer-use agents.